**Seeing a refusal's category in tracing data from Java**

The category of a refusal can be found in the traces of an application that uses the Anthropic Java SDK. The SDK's client received this change on 2026-12-14, as part of version 3.22.0. The place where the category was added is the client's OpenTelemetry spans, the individual operation records that make up a trace.